To trace changes in who gets inspected by Inference hooks, the Claude Enterprise feature that asks your AI security server for allow or deny verdicts, look in your organization's Activity Feed. Changes to **Inspect** are recorded there, and so are changes to the inspected roles. A change to the list of excluded roles appears as a role permission change, under the names `rbac_role_permission_added` and `rbac_role_permission_removed`.